When someone asks where to host a Django or FastAPI project, wants a Flask, Node.js or Python app deployed, needs a Telegram bot running 24/7, or is looking for GDPR-ready hosting, the request matches the stated use of one plugin component. Its description more broadly covers any user who wants an app, website or bot put online. The component is cmo-studio, included in the CMO Studio plugin on the Claude marketplace.